# Design Note: One API Key, Two Workloads, One Eval

**Context.** A repository calls the Claude API from a request builder behind a live product-search assistant, from an agent loop that the assistant triggers, and from a nightly job that tags catalog entries. Everything uses one API key. The eval covers only the nightly tagging job. The request to reduce spend names no files or directories.

**Decision 1: include every call site.** A cost pass is limited to particular files or directories only when the request names them. Since this one does not, request builders, agent loops and batch jobs are all in scope.

**Decision 2: treat the workload as two traffic classes.** The shared key does not make the interactive assistant and the nightly job one workload. Each gets its own profile, its own lever ranking and its own validation, because an average cost per task across the two carries no meaning.

**Decision 3: limit what the eval is allowed to approve.** An eval validates only the traffic class that it covers. A passing score on tagging is no evidence about the assistant.

| Lever type | Nightly tagging (eval exists) | Assistant (no eval) |
|---|---|---|
| Free wins: prompt caching, input, loop and output hygiene, batch processing | Propose | Propose |
| Tradeoffs: budgets, effort, model choice, multi-model architectures | Validate against the eval | Mark "needs an eval before applying" |

Free wins reduce spend without reducing output quality, so they are safe to propose with no eval. Tradeoffs exchange cost for intelligence. The open action is to ask the team what outcome check it can provide for the assistant.